**What size should a screenshot be before it is sent to Claude?**

An application that forwards full-resolution screenshots or PDF files to the Claude API pays input tokens for pixels the task may never need. Shrinking each file first, to the resolution the job actually calls for, removes that spend. With no better number available, 1280×720 works as a safe default and holds a single image to around 1,200 tokens under the current formula, which the Vision documentation should confirm. This practice is called pre-downscaling, and it happens before the request is sent.